Whether an incoming JWT (JSON Web Token) qualifies under a Claude API federation rule depends on which match fields have been filled in. All of the populated ones have to pass, while those left out are skipped. If both `subject_prefix` and `audience` are set, for example, passing only one of them is not enough. The object that holds these fields is `FederationRuleMatch`.